**Q: I figured `mcpdod.token` was a permanent credential for the MCP Inspector, so I was going to save a copy. It vanished after I ran `mcpdo daemon stop`. Did I break something?**

Nothing is broken. `mcpdod.token` holds the IPC bearer token for `mcpdod`, mcpdo's background daemon in Inspector v2, and every request to the daemon must carry that token. The file is written when the daemon starts and removed at a clean shutdown, which is what `mcpdo daemon stop` performs.

It sits in the daemon directory with mode `0600`. In the default shared mode, the command that starts the daemon generates a random 256-bit token, and other mcpdo commands run by the same user read it from this file. After a crash, the replacement daemon writes a new token. Any process running as your user that learns the directory can read the file.